Local Falcon, a plugin in the Claude marketplace, follows a repeated naming pattern for its trend, location and keyword reports. Each report type has a list tool with a plural name and a get tool with a singular name:

```
listLocalFalconTrendReports
getLocalFalconTrendReport
listLocalFalconLocationReports
getLocalFalconLocationReport
listLocalFalconKeywordReports
getLocalFalconKeywordReport
```

That makes six tools in three pairs, one pair per report type.